Pattern-specific attacks are how verifiers examine a proof in the math-olympiad skill from Anthropic's claude-plugins-official repository. A verifier is not asked "is this correct?" but instead "does this make the #40 mistake? the #4 mistake?", where the numbers identify particular mistakes. The skill's stated principle is that specific beats generic. It also supplies a 7-category refutation taxonomy, which the verifier uses as a checklist.